**Controlling downloads from SSH hosts and WSL**

What a user can download from WSL or an SSH host in Code depends, in Claude Desktop on 3P, on whether an admin policy exists. With no value chosen, downloads cover documents, images and small text, but in the absence of any admin policy the behavior is `all`, meaning every file except blocked types. That is why a script-installed configuration file should state `limited` explicitly. The third available value is `none`. These values belong to `remoteFileDownloads`, an enum key labeled "SSH and WSL file downloads" and supported since version 5.1231.0.